**Halving the cost of a plugin eval while tuning graders**

An author who is still refining graders for a Claude Code plugin often has no use for the no-plugin comparison, and skipping it cuts the cost in half. Each case then runs with the plugin only, leaving out the `W/OUT` score and `Δ`. The option for this is `claude plugin eval . --ablation none`. Be careful comparing its scores with two-arm results: a two-arm run excludes some graders from the score, such as `tool_used` graders on `Skill`, while single-arm mode under this flag excludes nothing, so absolute scores can differ.